ERP Pre-Sync is a TRES Finance report in the ERP Reports category, where ERP refers to the enterprise resource planning system that TRES syncs to. Its API type is `PRE_SYNC_JOURNAL`. The export has 2 tabs: Chart of Accounts Summary and raw_data, which has 58 columns. The tres-report-advisor catalog in the TRES Finance plugin for Claude Code gives its key columns as TX Hash, Date, Classification, Debit Account, Credit Account, Debit Amount, Credit Amount, Configuration Status, Missing Account Flag, Fiat Value and ERP Document Type.